**Q: A while back I typo'd the only tool in a subagent's list, and it still ran, just with a weird blank answer. Now the same mistake gets a hard refusal. Did Claude Code change?**

It did, in v2.1.208. In earlier versions, when every entry in a subagent's `tools` list failed to match a usable tool, Claude Code launched the subagent anyway with no tools, and it could return an empty or confusing result.

From v2.1.208 on, Claude Code refuses the launch and shows "Agent '<name>' would be spawned with zero tools — refusing", with the failed entries grouped by what went wrong. A typo such as `Grpe` for `Grep` is reported as unrecognized, so you can fix it directly.